# Troubleshooting: missing or unexpected `vcs.*` attributes in Claude Code telemetry

These entries apply to Claude Code v2.1.269 or later with `OTEL_METRICS_INCLUDE_REPOSITORY=true`. With that setting, Claude Code derives repository attributes for its OpenTelemetry exports once per session from the `origin` remote.

**No `vcs.*` attribute appears at all.** Three conditions cause Claude Code to leave the whole set out: the session has no `origin` remote, the remote isn't URL-shaped, or the only enclosing repository is your home directory.

**`vcs.owner.name` is missing while the URL and name are present.** This attribute carries the owner or group path, and it is omitted when the remote path has a single segment.

**`vcs.provider.name` is missing.** Only four values exist: `github`, `gitlab`, `bitbucket`, and `gitea`. Claude Code sets one when it recognizes the remote's host or URL shape, and it omits the attribute otherwise.

**A filter on the repository name matches nothing.** All values are lowercased. A repository called `Example-Repo` is reported in `vcs.repository.name` as `example-repo`.

**The URL differs from the configured remote.** `vcs.repository.url.full` is the browser URL without `.git`, such as `https://github.com/example-org/example-repo`. Credentials, query strings, and fragments from the remote URL never appear in any of the values.

**One Bitbucket Cloud repository appears under two hosts.** Check the Claude Code version that sent the data. Before v2.1.335, a remote on `ssh.bitbucket.org` reported that host in `vcs.repository.url.full` and had no `vcs.provider.name`. From v2.1.335, such a remote produces the same values as a remote on `bitbucket.org`.